**Q: I wrote a skill for Claude Code with a hook that approves certain tool calls. It works for me normally, but in auto mode the approval seems to do nothing. Bug?**

No, that's deliberate. Claude Code 2.1.345 (December 10, 2026) changed auto mode to ignore approvals that come from hooks belonging to skills, commands and agents. Where the hook is defined decides the outcome: hooks in your settings and hooks in plugins can still approve in auto mode, while those attached to a skill, a command or an agent cannot. If you need that approval to count in auto mode, define the hook in your settings or in a plugin instead of in the skill.